A tester writing up results faces an awkward case: the page could not be inspected at all. Marking it broken seems unfair, and marking it fine seems reckless. He also wonders which way to lean when the evidence is ambiguous.

The Verifiable React sample in Anthropic's anthropics/cwc-workshops repository separates these situations on purpose. Among its verdicts, `PASS | FAIL | BLOCKED | SKIP`, the verdict `BLOCKED` means the runner couldn't observe, while `FAIL` means it observed and the result was wrong. The tester's uninspectable page matches `BLOCKED`.

For doubtful cases, the sample's runner fails. Its stated reasoning weighs the two possible mistakes: a false PASS ships bugs, while a false FAIL costs one more look.